The revocation request to `auth.claude.com` is the cleanup tool after `POST /v1/user_profiles/{id}/unlink` returns `503` in Linked billing (Claude Platform OAuth, beta). That status means only some connections might have ended. Send one revocation for each `connection_id` stored before the failed call. It works at any time, ends what's left, and leaves a newer connection alone. In Python, with your app's client assertion JWT in the file that `CLIENT_ASSERTION_FILE` names:

```python
import os
from pathlib import Path

import httpx2  # comes with the Anthropic SDK

assertion_file = Path(os.environ["CLIENT_ASSERTION_FILE"])

response = httpx2.post(
    "https://auth.claude.com/v1/oauth/revoke",
    json={
        "connection_id": "ocon_01HV9Z",
        "client_id": "clid_01ABcDeFgHiJkLmNoPqRsTuV",
        "client_assertion_type": "urn:ietf:params:oauth:client-assertion-type:jwt-bearer",
        "client_assertion": assertion_file.read_text().strip(),
    },
    timeout=10,
)
```